Newly hired as AI governance counsel, a lawyer notices that the plugin's draft assessments follow the team's format. She wants to see where that knowledge is kept, and who is listed as approving these documents.

The `aia-generation` skill in the ai-governance-legal plugin (Anthropic's anthropics/claude-for-legal repository) begins each AI impact assessment by reading the team's practice profile at this path:

```
~/.claude/plugins/config/claude-for-legal/ai-governance-legal/CLAUDE.md
```

The section headed `## Impact assessment house style` holds four items: what triggers an impact assessment at this company, the structure template extracted from the seed assessment (the reference assessment that the team supplied), the typical depth, and who signs off. The skill's first step is to confirm that this house style is populated, so opening that section answers both of her questions.